Visa checks and compliance paperwork are among the workforce tasks that have named tools once Claude is linked to a Deel account. A submitted compliance document is the subject of `download_submitted_compliance_document`, while a template for an employee compliance document is the subject of `download_employee_compliance_document_template`. Visa requirements are matched by `check_visa_requirement`. The three tools belong to Deel, a plugin listed in the Claude marketplace.